**Q: I saw something called Middesk in the Claude plugin marketplace. What does it actually give me?**

The Middesk plugin, listed in the Claude plugin marketplace on claude.com, brings three things from Middesk into Claude: business verification, orders, and instant risk signals. Its listing sums it up as "Business verification, orders, and instant risk signals from Middesk, via Middesk's hosted MCP server." MCP is the Model Context Protocol, which connects Claude to outside services, and in this case Middesk hosts the server itself. The listing page has an "Add to Claude" button for adding the plugin.